**I always test the same settings page of my local app. How do I get the Claude Desktop preview onto that page?**

Let the preview open, then ask Claude to navigate to the page, for example by telling it to go to your settings page. You can't set that page as the starting address in the configuration. The `url` field in `.claude/launch.json`, the file that defines preview servers for the Claude Desktop Code tab, accepts only the server's origin when the address is a localhost one. Adding a path or a query to it is reported as a configuration error, a restriction that exists for security. The rule applies to `localhost`, `*.localhost` subdomains, `127.0.0.1`, and `::1`.